After opening the eval report for a Claude-powered hotel concierge, a product manager says he would like the difference between two prompt versions shown right on the page. The report came from `build-report-lite.mjs`, the claude-api skill's lite builder, which gives a per-variant summary, a sortable case table and trace links, but no on-page diff.

The developer's first idea is to replace `report.html` with a custom page. The skill's eval workflow (`/claude-api build-eval`) handles the request differently. Whatever the deliverable lacks, whether a diff, a chart or a dashboard, is built as an additional page that sits next to it. The generated `report.html` stays in place and remains the deliverable. The rules for the extra page are in the skill's `shared/evals/report/SCHEMA.md`, under "Pages beyond `report.html`". Such pages are made only when someone asks; they are not offered unprompted.